**Approvals and the last state report in the browser toolset**

An approval in the browser toolset of the Claude Python and TypeScript SDKs (beta) rests on the most recent state report, which comes from the `_browser_state` method in Python and `browserState` in TypeScript. The page is free to change after that report is made. The SDK doesn't look at the page again before the approved call runs, so the call may act on a page that differs from the reported one.